**`decision` and `reason_code` on `claude_code.safety_event`**

`decision` on Claude Code's `claude_code.safety_event` OpenTelemetry event (v2.1.307 through v2.1.311, not sent from v2.1.312) is `"accept"`, `"reject"`, or `"sent_back"`. The last value means a hook blocked a result or turn end. `reason_code` gives the check's reason, such as `"rule:policySettings"`, `"mode:dontAsk"`, `"hook:PreToolUse"`, or `"classifier:auto-mode"`. When a managed-settings deny rule refuses a Bash command, the event includes:

```json
{
  "category": "managed_policy",
  "decision": "reject",
  "decision_source": "config",
  "reason_code": "rule:policySettings",
  "rule_source": "policySettings"
}
```